# The one-way cost of changing a prompt cache duration

Each prompt cache entry on the Claude API is written with a duration of 5 minutes or 1 hour. The two directions of change within a conversation behave differently. Anthropic tested both on October 21, 2026, on the Messages API with Claude Fable 5.1, Claude Opus 5.5, Claude Sonnet 5.5 and Claude Haiku 5.5, using no tools, adaptive thinking and `high` effort.

Going down was harmless. When a conversation was already cached at 1 hour, a 5-minute request read the whole of it and wrote just the turn it added (12 of 12).

Going up forced one complete rewrite. In a conversation cached at 5 minutes, the first 1-hour request that added a turn found nothing to read and wrote the entire prompt at the 1-hour price (55 of 55). The next 1-hour request read everything (36 of 36). One part could be spared: a system prompt cached at 1 hour from the very first request was still read (12 of 12).

Resending the unchanged conversation at 1 hour did not avoid the rewrite. Such a request read the 5-minute entries but left their expiry alone, and the same request 8 minutes later read nothing.

At just over 100,000 tokens, with `max_tokens` at 16 and list prices, the rewrite compared with an ordinary cached turn as follows:

| Model | First 1-hour request that added a turn | Turn that read the cache |
| --- | --- | --- |
| Claude Fable 5.1 | $2.01 USD | $0.026 USD |
| Claude Opus 5.5 | $0.80 USD | $0.020 USD |
| Claude Sonnet 5.5 | $0.40 USD | $0.010 USD |
| Claude Haiku 5.5 | $0.10 USD | $0.005 USD |

The Claude Haiku 5.5 row uses its long context prices.